**Example Claude Cowork prompt for a customer-facing postmortem**

This prompt, run in Claude Cowork against an incident's working folder, drafts the review that customers will read. INC-4417 is the sample incident ID.

```
Draft the customer-facing incident review for INC-4417. Pull the war-room thread, tickets from the impact window, deploys from the prior 24 hours, and direct customer quotes. Reconstruct the timeline, quantify how many customers were impacted and for how long, and write the first cut in our template with recommended remediation owners.
```

It names the audience, lists four inputs and then asks for a timeline, impact figures and a templated first cut.